**Pre-merge checklist for PHP code that calls Claude Fable 5.2**

Run through these items before merging new code that uses the Anthropic PHP SDK with `claude-fable-5-2`. They concern refusal fallbacks, the mechanism that passes a refused request on to another model.

**1. Has the code opted in?** Nothing falls back automatically. A refused Claude API request ends where it is unless fallbacks were requested, so the server-side `fallbacks` parameter belongs in new Claude Fable 5.2 code by default.

**2. Are all three server-side pieces present?** This is a beta feature, and it needs the following together:
- the `fallbacks` parameter, naming `claude-opus-4-8` as the fallback model;
- the beta header `server-side-fallback-2026-07-01`;
- the beta messages call, `$client->beta->messages->create()`.

**3. Does the mechanism match the provider?**

| Provider situation | Mechanism |
|---|---|
| Server-side fallback supported | `fallbacks` parameter |
| No server-side support | `RefusalFallbackMiddleware`, with which the SDK retries `->beta->messages` calls |
| `MantleClient` (Amazon Bedrock) | Retry written by the developer |
| `Foundry\Client` (Microsoft Foundry) | Retry written by the developer |

Claude Fable 5.2 itself is not offered on `MantleClient`, so the Bedrock row applies to code that runs other models there.

**4. If the middleware is used, is its state scoped to the conversation?** The middleware works with a state object, `BetaFallbackState`. Each conversation gets exactly one:

```php
$state = new BetaFallbackState(); // when the conversation begins
```

It is passed as `requestOptions: ['fallbackState' => $state]`. Reject a change that builds a fresh state for every turn of one conversation, and likewise one that shares a single state among separate conversations.